Where does a team get a price when it wants to host Claude's managed agents itself? The answer comes from the team's Anthropic account contacts. Anthropic's pricing page gives rates for Claude Managed Agents tokens and session runtime, yet for the self-hosted variant it directs customers to their account team. Any cost estimate for self-hosted Claude Managed Agents therefore starts with reaching out to that Anthropic account team.